**Important severity in the ib-check-deck skill**

Important is the middle severity level in the ib-check-deck skill of the Pitch Agent plugin, published in Anthropic's anthropics/financial-services repository. It carries the label "should fix" and sits between Critical and Minor. Four kinds of presentation issue fall under it: casual or informal language, vague claims without specificity, terminology inconsistency, and missing chart sources.